**Counting MCP auto-connect token failures**

The number of logged failures can be lower than the number of times users tried to obtain an MCP server access token via enterprise managed authorization (auto-connect). The Claude Compliance API may record a run of failures sharing one cause only once, until that cause changes. It also omits requests refused ahead of an exchange attempt, unless the `error_type` is `identity_assertion_refused` or `connector_scope_not_granted`. The outcomes it does report carry the type `mcp_server_managed_auth_token_exchanged`:

```
GET /v1/compliance/activities?activity_types[]=mcp_server_managed_auth_token_exchanged
```